`otlpAuthMode`, labeled "Collector authentication", is a managed-configuration key in Claude Desktop on 3P (third-party deployments), available since version 1.30096.1. It accepts `none` or `inference-credential`. With `inference-credential`, the app sends the user's bearer-token inference credential to the OpenTelemetry collector. That same credential can make model requests as the user, so this mode is only for a collector you operate. For a collector you do not operate, set `otlpHeadersHelper` and give it a credential that can only send telemetry.